The variance-commentary skill, published in Anthropic's anthropics/financial-services repository on GitHub, works from three inputs: current-period actuals, prior-period actuals and budget. All three must cover the same scope. From them the skill has Claude produce a commentary table, which sets out the account lines flagged for comment along with an explanation of their movement.